December 15, 2026 (UTC) is a date to know when old figures shift: some usage from before it can change projects, which leaves the organization's total as it was. The other main explanation is a later change to usage and cost under the data freshness rules, and it's the one that applies if the total changed too. Both affect past months in reports by project or project tag from Claude Platform's Usage and Cost Analytics API, a beta that uses the header `analytics-usage-cost-2026-08-24`.